**`registerAppResource` in the MCP Apps TypeScript SDK**

`registerAppResource`, imported with `RESOURCE_MIME_TYPE` from `@modelcontextprotocol/ext-apps/server`, registers the UI resource of an MCP App. It takes the server, a name, a URI, an object (empty here) and an async callback that returns `contents`. In this example, `widgetHtml` is the widget's bundled HTML string, and `_meta.ui` requests a borderless frame and allows Claude's font origin.

```ts
import {
  registerAppResource,
  RESOURCE_MIME_TYPE,
} from "@modelcontextprotocol/ext-apps/server";

registerAppResource(server, "My Widget", "ui://my-app/widget.html", {}, async () => ({
  contents: [
    {
      uri: "ui://my-app/widget.html",
      mimeType: RESOURCE_MIME_TYPE,
      text: widgetHtml,
      _meta: {
        ui: {
          prefersBorder: false,
          csp: { resourceDomains: ["https://assets.claude.ai"] },
        },
      },
    },
  ],
}));
```